The session was created and reported `"running"`, yet the agent behind an engineering team's internal glossary has said nothing. The developer realizes he never gave it a question and looks for a way to do so without leaving the shell.

In Claude Managed Agents, a user's message reaches a session as an event of type `user.message`. The `ant` CLI sends it with `ant beta:sessions:events send`:

```bash
ant beta:sessions:events send \
  --session-id session_01JZCh78XvmxJjiXVy3oSi7K \
  --event '{type: user.message, content: [{type: text, text: "Summarize the benefits of type safety in one sentence."}]}'
```

The value for `--session-id` is the `id` that `ant beta:sessions create` returned. The `--event` argument holds the event's `type` and a `content` list, here a single block of type `text` carrying the question. To ask something else, he changes the string in `text`.